**The buffered `agent.message` closes the preview**

The buffered `agent.message` is the authoritative record of an agent's response in Claude Managed Agents (beta), emitted once the model request that produced it completes. In the Python SDK preview pattern it replaces the snapshot built from event deltas and ends that preview. The code pops the entry from `previews`, the developer's dictionary of snapshots by event ID, and passes it with the event to the helper.

```python
match event.type:
    case "agent.message":
        preview = accumulate_managed_agents_event(
            previews.pop(event.id, None), event
        )
        text = "".join(block.text for block in preview.content)
```